On her first day with a new project, a junior developer named Ngozi wants the smallest possible test: send one short sentence and learn how many tokens it takes, with no reply generated. Her team uses Claude through Google Cloud (Google managed).

Claude's Token Count API (beta reference) fits, since it counts the tokens in a Message without creating it. A stripped-down curl request carries two headers and a body holding the version, the model and one message:

```bash
curl https://aiplatform.googleapis.com/v1/projects/$ANTHROPIC_VERTEX_PROJECT_ID/locations/global/publishers/anthropic/models/count-tokens:rawPredict \
    -H 'Content-Type: application/json' \
    -H "Authorization: Bearer $(gcloud auth application-default print-access-token)" \
    -d '{"anthropic_version": "2026-10-21", "model": "claude-opus-5-5", "messages": [{"content": "Hello, world", "role": "user"}]}'
```

Ngozi sets `ANTHROPIC_VERTEX_PROJECT_ID` to her Google Cloud project first. Later she can extend the body with `system`, `thinking` and `tools`.